An expense-audit agent on the Claude API fetches reports for a long list of employees. The model is called again after each fetch, though it has nothing to decide until all the reports are in.

Programmatic tool calling fits a run of tool calls that needs no reasoning in between. Claude writes one script that makes all the calls, and the model isn't sampled again until that script finishes. The model calls between fetches drop out of the loop.

The feature carries a fixed overhead, so it does not pay off everywhere. A job of a few small calls gains little. So does a job where each call depends on reading the last result, such as following up on one suspicious receipt step by step. The developer should check availability and parameters in the Programmatic Tool Calling documentation, then time the bulk fetch with and without it.